A litigation-support platform holds, in its own case database, the names and emails of employees tied to a matter. Its developer must turn that list into the matching Claude Enterprise chats and projects without emailing admins for account IDs.

This is the typical eDiscovery flow with the Compliance API, and it has three steps:

1. List users for one or more organizations with `GET /v1/compliance/organizations/{org_uuid}/users`, using a Compliance Access Key that has `read:compliance_user_data`.
2. Filter those records against the platform's own external records, for example by matching `email` to the case database.
3. Feed the resulting `user_...` IDs into chat and project queries. Retrieval of chats and messages takes them in the `user_ids[]` filter.

The user list includes only active members, so step 1 does not return people already removed from the organization.